Writing type definitions for her team's Anthropic client library, Amara reaches the part that records whether a setting is on or off. She wonders whether to model it as a true-or-false flag or as something else.

In the Claude API's Compliance Settings, the type is `ComplianceSettingsState`, and it is one of two objects. `ComplianceSettingsStateEnabled` has `type: "enabled"`, with a default of `enabled`. `ComplianceSettingsStateDisabled` has `type: "disabled"`, with a default of `disabled`.

```json
{"type": "enabled"}
```

```json
{"type": "disabled"}
```

Amara therefore models `ComplianceSettingsState` as a union of those two object types instead of a boolean. Her code tells them apart by reading the `type` field, which holds the string `"enabled"` in one variant and `"disabled"` in the other.